# Working with cloud sessions at claude.ai/code

A cloud session is a Claude Code session that runs on cloud infrastructure, either managed by Anthropic or on an organization's self-hosted environment. Cloud sessions are available on Pro, Max, Ultra, and Team plans, and to Enterprise users whose seat includes Claude Code. The sidebar at claude.ai/code lists them, and from it you can review changes, share a session with teammates, archive finished work, or delete a session.

## Permission modes

Each session has a permission mode, such as auto mode or plan mode. Outside Projects, the mode dropdown is where you pick it. The dropdown is available when you create the session and also while the session runs, so the first choice can be changed later.

Two kinds of interruption leave the mode intact. When the Anthropic-hosted environment behind a session has expired and you reopen the session, Claude Code resumes it in the mode it was in. The same holds when a self-hosted runner released the session while it was idle and you send it a message. A session left in plan mode on Friday therefore comes back in plan mode on Monday in either case.

## Feedback on changes

Review takes place in the diff view, which shows what the session changed. You can leave inline comments on specific lines, and you send those comments to Claude with your next message. The view measures the session's changes against its base branch by default. Selecting **Compare against** lets you pick any other branch in the repository, which helps when you want to see how the session's work differs from a release branch.